Calling the Claude API directly is not a precondition for giving Claude files that survive between sessions. Developers who access Claude through Microsoft Foundry, through either the Google managed or the Anthropic managed Claude Models on Google Cloud, or through Claude Platform on AWS, Amazon Bedrock (bedrock-runtime) or Amazon Bedrock have the same capability. It comes from the memory tool, which those platforms offer on the Messages API for all models.